A game studio runs a level-testing agent in sandboxes on its own machines. One morning the agent reports that it is waiting for the client, yet the client finds no question to answer and no error in its own logs.

For a self-hosted sandbox in Claude Managed Agents (the beta `client.beta.sessions` API), this combination has a specific meaning. Normally, a `session.status_idle` event with `stop_reason.type` `requires_action` says that the agent awaits a client-side event. The developer should look for a pending `agent.tool_use` or `agent.mcp_tool_use` evaluated as `ask` (needing confirmation), or a pending `agent.custom_tool_use`. If none exists, the worker failed the work item that it had claimed.

The typical cause is a memory-store mount error. That error is logged only on the worker host, so the studio should read the logs there, fix the host and send `user.interrupt` to re-queue the work.